Nine tools come with one Claude Desktop plugin for finding code by meaning rather than by keywords alone. Five of them are `search_code`, `grep_code`, `file_outline`, `index_project` and `reindex_file`, and the remaining four are `file_history`, `file_diff`, `project_stats` and `set_project`. The plugin that supplies this set, as shown in the Claude marketplace, is KARP Inspector Lite.